**Deciding which side is wrong when Terraform refuses to run on the Claude API**

If the Anthropic Terraform provider won't even produce a plan, compare the organization that your credential belongs to with the one in the provider block. The provider makes that comparison itself before planning or applying and stops on a mismatch. When the block is right, switch to credentials for that organization. When the credential is right, update `organization_id`. The error states both IDs:

```text
the configured credentials belong to organization 11111111-..., but the
provider is pinned to organization_id = 00000000-...; refusing to plan or
apply. Use credentials for that organization or update organization_id
```